Attaching a customer-managed key (CMEK) to a Claude Console workspace doesn't put everything in your own bucket under that key. With customer-owned storage, the type of data decides which keys apply. Some stored data is encrypted by just one key, the one created with the bucket. Two data types fall into that group: Transcripts and Safety Cases.